**I deleted the looping symlink and put a real `skills/` folder in my plugin. How do I get Claude Code to pick it up now?**

Run this command in Claude Code:

```text
/reload-plugins
```

Restarting Claude Code works as well. Either one loads the plugin or component that was skipped with a `path couldn't be checked` error, which appears when the operating system returns something other than "not found" for a plugin path.

The same final step follows the other repairs for that error, whether you remounted a network share after `EIO` or `ESTALE`, or restored your execute permission on the directories above the path after `EACCES`. Fix the path first, then reload or restart.